**Changes that leave the data controls timestamp alone**

A region can enter or leave the `suspended` status, a retired key or bucket entry can be removed, and `last_checked_at` (the region's last successful answer from Google Cloud KMS) can change on its own, all without moving the timestamp on a project's data controls for Claude on Google Cloud's Agent Platform. What moves it is an update that changes a control, or another change in a region's status. The Claude API's beta response gives this RFC 3339 time as `updated_at` on `BetaGoogleManagedProjectDataControls`.